An environment in Claude Managed Agents (beta, header `managed-agents-2026-04-01`) defines the sandbox configuration where an agent runs. A developer creates the environment once and then references its ID each time a session starts. Several sessions can point to the same environment without sharing a sandbox: every session receives its own isolated sandbox, which is a fresh Linux container.